**Q: New to GKE here. The Helm chart for Claude Managed Agents sandboxes has a DNS option, and I don't know which value fits my cluster. How do I tell?**

The `cma-sandboxes` chart's `gke.dns` setting describes how your GKE cluster serves DNS, and it takes one of three values:

- `kubeDns`, the chart's default
- `cloudDns`, for Cloud DNS for GKE, which Autopilot clusters use
- `nodeLocalCache`, for a Standard cluster on kube-dns that runs NodeLocal DNSCache

A Standard cluster runs NodeLocal DNSCache when this command prints `True`:

```sh
gcloud container clusters describe CLUSTER --format 'value(addonsConfig.dnsCacheConfig.enabled)'
```

If you choose `nodeLocalCache`, also set `gke.kubeDnsUpstreamIP`, because the chart refuses the one without the other.